The first instinct of a cheese cooperative's developer is to upload again. She is setting up automated releases for a ripening-log plugin, and the version she chose to start from is blocked by its check.

During the setup of a Plugins API release pipeline, uploading comes last. She takes the first case that fits:

1. Another stored version has the content she wants served. She repeats the step **Check the scan of the version you want served** for it.
2. The plugin is not pinned, and the content scan does not withhold its served version, the one members currently get. She completes setup with the served version, then uploads the new one through the steps for each new build.
3. Otherwise, she uploads a new version and repeats the scan check for it.

The order matters because members can lose an unpinned plugin after an upload.